To save effort, a developer at a cosmetics manufacturer proposes one bypass rule: stop decrypting every Anthropic hostname for the host that links Claude to the formulation-catalog tools. The company's gateway intercepts TLS and enforces Tenant Restrictions, Claude's network-level access control with a list of organizations.

The rule is too wide for an MCP tunnel in Claude Enterprise. With Tenant Restrictions in use, `api.anthropic.com`, which the setup component calls, must stay under interception. This holds whether the forward proxy inspects all connections or exempts the tunnel client.

The bypass can name `elm.relay.anthropic.com` and `maple.relay.anthropic.com` only, limited to the tunnel stack's egress addresses. The Tenant Restrictions list must also include the organization that owns the tunnel. For the intercepted setup requests, the proxy passes `anthropic-beta` unchanged and keeps `Authorization` out of its logs.